The synthesize-research skill in Anthropic's product-management plugin names fictional personas, static personas and personas without implications among its common persona mistakes. Fictional personas are made up from assumptions rather than research data. Static personas are never updated as the product and market evolve. On personas without implications, the skill says that "a persona that does not change any product decisions is not useful."